Cryptographic signatures and proofs do not amount to a certification. On Claude Platform, a customer can verify that committed Access Transparency events were not removed or altered, yet the mechanism behind that check is informational only: it was neither built nor certified to meet a regulatory, privacy, or security requirement. Judging its fit with the customer's obligations falls to the customer. This caveat applies to the Access Transparency transparency log, which is in beta and is read through the Compliance API.